**When to contact a university administrator about Claude**

University administrators are the suggested contact for two kinds of questions about Claude. One kind concerns a person's own account on the Claude for Education plan. The other concerns the LTI 1.3 integration between that plan and Canvas by Instructure, which is called the Claude LTI.